If you sign in to Claude Code with a claude.ai account, the MCP (Model Context Protocol) servers you set up on claude.ai show up in your sessions without being added a second time. This happens only while a claude.ai subscription login is the authentication method in use. These claude.ai servers are called connectors, and the place to see and manage them inside Claude Code, each flagged as coming from claude.ai, is the panel opened by:

```text
/mcp
```